**Preparing a contacts sheet for TRES Finance**

A row such as `Binance Hot Wallet | 0xABC... | Exchange` holds everything a TRES contact import needs: a name, an address and a tag. The headers for those values are Contact Name and Contact Address, both required, and Contact Tag, which is optional and accepts a comma-separated list like `Exchange, Custodian`. Rearranging columns or changing the headers' letter case causes no problem, and leftover columns, including the export skill's "Address details" enrichment, are passed over. These are the format rules of tres-import-contacts, a skill in the TRES Finance plugin for Claude Code.